**How to review a contract and schedule an attorney with the LegalZoom plugin**

These steps follow the usage instructions in the Claude plugin marketplace listing for the LegalZoom plugin.

1. **Supply the contract.** Attach it or paste it in. The plugin's review command works on PDF files, DOCX files and pasted text.

2. **Run the review.** Type the command below to get an AI-driven risk assessment of the contract.

```
/review-contract
```

3. **Ask in plain language if you prefer.** The command is not the only way in, because the plugin also takes ordinary questions. Its listing offers two examples: "Review this NDA for red flags" and "What are the liability risks in this agreement?"

4. **Read the analysis.** Note any flagged issues that you want to raise with a lawyer.

5. **Confirm that you have the required plan.** The next step uses attorney-assist, the plugin's skill for reaching a lawyer, and that skill requires a LegalZoom Business Attorney Plan.

6. **Schedule the consultation.** Use attorney-assist to book time with a licensed attorney about the flagged issues. The skill connects you directly to a LegalZoom attorney with full conversation context. Along the way it verifies your plan entitlements, matches you with the right legal specialty and compiles relevant documentation. It also displays real-time attorney availability, listing named professionals and specific time slots.